`.credentials.json`, `agent-memory/`, `jobs/` and `daemon/` are state files in `~/.claude/` that Claude Code users should keep. `.credentials.json` holds your login credentials, `agent-memory/` holds subagent memory, and `jobs/` and `daemon/` hold background session state. They belong to a set of additional files that appear depending on which features you use, beyond standard application data such as transcripts and `history.jsonl`. Within that set, caches and lock files are safe to delete.